**`skills`, `hooks`, `mcpServers` and `lspServers` keep their defaults**

`skills` in a Claude Code plugin manifest adds to its default location: Claude Code still scans `skills/` and loads the listed directories alongside it. `hooks`, `mcpServers` and `lspServers` merge. For these three keys the default file loads first, and whatever `plugin.json` declares is merged into it. With the manifest below, skills come from both `skills/` and `extra-skills/`.

```json
{ "skills": ["./extra-skills/"] }
```